**Six pitches on a startup studio's whiteboard**

Partners at a startup studio are weighing six ideas, all built on Claude, and want to know which ones leave users free to ask for nearly anything. On Claude Platform, an offering is classified as promptable or non-promptable according to what its end customers can do. The studio's ideas happen to mirror the six typical promptable offerings:

1. A coding assistant, where customers describe any feature, fix, or script.
2. A general-purpose assistant, where they ask anything.
3. A model gateway or resold API access, where they send their own prompts.
4. An agent or app builder, where they write instructions for agents of their own.
5. An open-ended drafting tool, where they request a document and direct edits.
6. A video generator, where they describe any scene.

Each entry is a typical version. If a pitch ends up working differently, the partners classify it by its actual behavior.